# Admin briefing: the reach of the claude.ai retention setting in the Compliance API

One setting in claude.ai governs two kinds of data that an organization can access through Anthropic's Compliance API. It is the organization's retention policy, found on the Data and privacy page under **Organization settings**.

## Content created in claude.ai

Chat, file, and project content is the first kind. It lasts as long as the organization's policy says, although a user can shorten that by deleting the content earlier.

## Local session transcripts

The second kind is less obvious, since it does not originate in the claude.ai chat window. Local session transcripts record sessions that run on users' own machines, in apps such as Cowork and Claude Code. Their default storage period is 6 years. When the organization sets a custom conversation retention period that is finite, that period replaces the 6 years. Two cases follow other rules: local sessions with zero data retention (ZDR) in effect are not captured at all, and organizations with HIPAA readiness enabled have only Cowork and Claude Code local sessions captured, with transcripts stored for 30 days.

## Remote session transcripts

Remote session transcripts are a separate category. They come from Cowork in the cloud and from Claude Tag, and no default retention period exists for them.

Cowork therefore appears in two categories, and the place where a session runs decides which applies. A Cowork session on a user's laptop yields a local transcript with the 6-year default. A Cowork session in the cloud yields a remote transcript with no default period.